A freelance translator uses Claude without paying and has been asked by an agency to collaborate on written documents. She wants to know whether she has to upgrade before she can work with docs in Claude. She does not, because Claude Docs is available on the Free plan. As stated on December 2, 2026, Claude Docs is available on six plans: Free, Pro, Max, Ultra, Team, and Enterprise. So the agency, if it is on Team or Enterprise, has Claude Docs as well. When the agency shares a doc with her, she can export most such docs by clicking Export and choosing a format like Word or Google Docs. Anthropic points to its Help Center for more details.